For a course on technology purchasing, a business student is collecting cases where the place a model is hosted mattered as much as its performance. He needs one with the buyer's reasoning on record.

Anthropic's case study on Tines supplies one. Tines is a workflow automation platform for security and IT teams, and the deciding factor in its choice of Claude was Claude's availability in Amazon Bedrock, which addressed Tines' strict security requirements. Stephen O'Brien, who leads the Product team at Tines, explained: "We run on Amazon Web Services (AWS), where Claude is conveniently offered. This enables us to build on AI models without networking over the public Internet, or introducing additional subprocessors of our users' data." He named two benefits, then: no networking over the public Internet and no additional subprocessors. Both follow from Tines already running on AWS.